A plan is finished when a colleague who missed the whole conversation could build the change from it with nothing else. Reaching that point takes questioning, so the engineer asks Claude what might break, where the most risk sits, and what alternatives it passed over. The draft being questioned comes from giving Claude the idea file, intent.md, and the design spec, spec.md, and requesting the changed files, the sequence of work and the proving tests. Anthropic describes these steps as the Claude Code plan mode play in the Build stage of "The AI-native SDLC playbook."